# Troubleshooting Claude Code behind private CAs, mTLS and proxies

Three Claude Code environment variables each turn off one automatic connection behavior. Every one of them is activated with the value `1`.

## A server with a private CA depends on a looped cross-certificate

**Cause:** Claude Code drops cross-certificates in the system store when they certify each other in a loop. A server whose private certificate authority (CA) needs one of those certificates is affected by the drop.

**Fix:** Set `CLAUDE_CODE_DISABLE_LOOPED_CROSS_CERT_DROP`, which needs Claude Code v2.1.316 or later.

```bash
export CLAUDE_CODE_DISABLE_LOOPED_CROSS_CERT_DROP=1
claude
```

## Tools execute twice behind a proxy or gateway

**Cause:** When a streaming request fails mid-stream, Claude Code has a non-streaming fallback. A proxy or gateway can cause that fallback to produce duplicate tool execution.

**Fix:** Set `CLAUDE_CODE_DISABLE_NONSTREAMING_FALLBACK=1` to disable the fallback.

## The mTLS files are re-read after connection errors

**Cause:** In mutual TLS (mTLS), the client presents a certificate and key. If an API request fails at the connection level, for example with a connection reset or a TLS handshake error, Claude Code reads the certificate and key again.

**Fix:** To stop the re-read, set `CLAUDE_CODE_DISABLE_MTLS_RELOAD_ON_STALE_CONNECTION=1` on v2.1.232 or later.

## A rotated mTLS certificate isn't loaded after a connection error

**Cause:** Check whether `CLAUDE_CODE_DISABLE_MTLS_RELOAD_ON_STALE_CONNECTION` is `1`. With the reload disabled, rotated files load at only two points: the next time Claude Code applies settings, or the next startup.

```bash
echo $CLAUDE_CODE_DISABLE_MTLS_RELOAD_ON_STALE_CONNECTION
```

**Fix:** Relaunch `claude` so that it loads the new files at startup.